Splitting Claude Enterprise skill usage by product surface takes `group_by[]=product` on the beta Get Skill Usage request (`GET /v1/organizations/analytics/skills`). Each row is then labeled `chat`, `claude_code`, `cowork`, `office_agent`, or `chat_cowork_unified`, the last standing for Chat and Cowork unified. These labels match the canonical product names used for Cost & Usage, and they are carried in the row's `product` field, which responses leave out without that grouping. Office Agent activity has one label, so the figures for Excel, Outlook, PowerPoint and Word come from `office_metrics` on the `office_agent` row.